Working with `.swift` files in Claude Code is enough to start Apple's SourceKit-LSP language server, since activation happens automatically. Beforehand, Swift must be on the machine: macOS users get it via Xcode, and Linux users get it from swift.org. With Swift installed, opening any Swift project is the remaining step described for the Swift LSP plugin in the Claude plugin marketplace.